**`.backend(...)` on `AnthropicOkHttpClient.builder()` (Java)**

`.backend(...)` is the builder step in Anthropic's Java SDK where you select Amazon Bedrock. Given `BedrockBackend.fromEnv()`, the resulting `AnthropicClient` calls Claude on Bedrock with the default AWS credential provider chain, and `message.content()` returns the reply.

```java
AnthropicClient client = AnthropicOkHttpClient.builder()
    .backend(BedrockBackend.fromEnv())
    .build();

Message message = client
    .messages()
    .create(
        MessageCreateParams.builder()
            .model("global.anthropic.claude-opus-4-6-v1")
            .maxTokens(256)
            .addUserMessage("Hello, world")
            .build()
    );

IO.println(message.content());
```

This request targets Claude Opus 4.6. The latest SDK defaults to API version `2026-10-21`, unsupported on Bedrock by models numbered 4.6 or lower, so keep an earlier SDK version pinned for them.